**Is routing on `name` enough for computer use and browser use calls?**

*My dispatcher for Claude API tools has always looked up handlers by the `name` of the `tool_use` block. I assumed the computer use and browser use toolsets would work the same way.*

Route those blocks on two fields. When Claude calls a member of either toolset, the `tool_use` block includes an extra `toolset_name` field whose value is `"computer"` or `"browser"`. The block's `name` holds the individual member tool being called, for example `screenshot` or `navigate`. So `toolset_name` tells you which toolset the call belongs to, and `name` tells you which member to run. Update your dispatcher to read both for these blocks.